To keep slide decks and designs on brand when using the Design and Slides features of Claude Desktop on third-party (3P), an organization can hand Claude a folder holding four kinds of brand material: colors, type, logos, and rules. Supplying it is an option on top of simply asking Claude for a deck or design. Anthropic's changelog calls this folder a design system.